**Where to find a strong input/output pair**

Writing an example for a Claude prompt from scratch is not the only option. A response that already earned a top score, ideally a 10 or whatever the highest score was, makes an excellent example once you copy its input together with its output into the prompt. These high-scoring responses are found in the HTML report from a prompt evaluation run.